**Q: Path from the root object to one participant's raw video in the Zoom Video SDK for Linux?**

The Zoom plugin's video-sdk skill, in Anthropic's knowledge-work-plugins repository, maps it level by level. Level 1 is the `IZoomVideoSDK` singleton, the one root object. Level 2 splits in two: session info, an `IZoomVideoSDKSession` obtained via `getSessionInfo`, and the feature helpers such as the audio and video helpers. Level 3, under the session, holds the `IZoomVideoSDKUser` objects, returned by `getMyself`, `getAllUsers` or `getRemoteUsers`. Level 4 is each user's `IZoomVideoSDKRawDataPipe`, which you get via `GetVideoPipe` for video or `GetSharePipe` for shared content. For a participant's video, then, the route is SDK, session, user, `GetVideoPipe`.